A maintainer of the anthropics/healthcare repository fixes a text-extraction bug in the Claude for Healthcare plugin. A reviewer then reports that the server handling contract documents still shows the old behavior.

The cause is a second copy of the code. The maintainer changed `scripts/extract.ts` in the doc-extract skill, the plugin's shared document-to-text script. The contracts MCP (Model Context Protocol) server bundles its own copy of the extractor at `servers/documents/src/extract.mjs`, which it carries so that its bundle stays self-contained. A change to one file does not reach the other.

The doc-extract skill's description states the rule for maintainers: "port fixes to both." To finish the work, the maintainer applies the same fix to `servers/documents/src/extract.mjs`. A fix that starts in the server's copy has to be carried over to `scripts/extract.ts` in the same way.